AWS IAM provides access control for Claude Platform on AWS. Policies written in standard IAM syntax grant or deny specific API actions on specific workspaces. Each action is named `aws-external-anthropic:<Action>`, and the namespace `aws-external-anthropic` doubles as the service name used for SigV4 signing. This statement allows one such action across workspaces:

```json
{
  "Effect": "Allow",
  "Action": ["aws-external-anthropic:CreateInference"],
  "Resource": "arn:aws:aws-external-anthropic:*:*:workspace/*"
}
```

Callers also need `sts:GetWebIdentityToken` and `sts:TagGetWebIdentityToken`, so this statement alone is not a complete policy.